**Q: I keep several background sessions going in Claude Code. Can I speak to one of them from agent view, or is voice limited to the main prompt?**

You can dictate from agent view when Claude Code voice dictation is in hold mode, the mode that records for as long as you keep the key pressed. Enable that mode with:

```
/voice hold
```

In agent view, put focus on the dispatch input or on a peek-panel reply, then hold your push-to-talk key and speak to dictate to a background session. The usual dictation requirements still apply, including a Claude.ai account and a local microphone.